**Q: Since I registered the Anthropic webhook for my Linear bridge, it only fires for sessions my bridge started, right?**

No. An Anthropic workspace webhook fires for every session in the workspace. If other agents, scripts or teammates share that Anthropic workspace, each of their `session.status_idled` events, sent when a session goes idle, reaches your endpoint too.

For that reason the setup guide for the Linear × Claude Managed Agents quickstart says the handler must filter. It calls `sessions.retrieve(id)` with the ID from the webhook, checks whether the session has the bridge's own `metadata` keys (`linear_session_id` and `linear_org_id`), and returns 204 for any session that isn't its own.